Two files change when Claude completes research for a device or drug protocol with the clinical-trial-protocol skill from Anthropic's healthcare plugin. The existing intervention metadata gains regulatory information, and a new file of roughly 10-15KB is created to hold the research findings. The skill keeps both in its waypoints folder:

```
waypoints/intervention_metadata.json
waypoints/01_clinical_research_summary.json
```

The first is updated, and the second is the research summary waypoint.